An insurance adjuster's triage tool maps each claims team to a Slack channel where Claude helps out. During code review, a colleague asks which identifier the mapping file should treat as permanent.

Slack's own workspace and channel IDs are the ones to key on. The Claude Tag API (beta, only for Claude Enterprise organizations) gives channels `slch_` IDs and workspaces `slws_` IDs, but removal followed by a new setup, or replacement of a channel's record, changes them. The old ID then returns `404`.

With Slack's IDs on file, the tool can always look a channel up again: call List Slack Channels with `slack_workspace_id` (required) and `slack_channel_id`. One item means the channel is set up and gives its current ID. An empty list means it isn't set up under those IDs. A `404` means the workspace isn't yours or is an Enterprise Grid workspace that isn't set up.